Structural is a root-cause bucket for failures left over when hill-climbing a Claude-powered app against a fixed eval. It has three tells, and any one of them qualifies. The content exists in the artifact being tuned, but the model didn't reach it. The same review finding recurs across rounds. Or one dimension, such as a language or a provider, underperforms regardless of which feature is targeted.